**Two IDs in the delete URL for Claude Tag Bundle credentials. Which goes where?**

The prefixes tell them apart. The Claude API's beta Delete Bundle Credential endpoint has this path:

```
DELETE /v1/organizations/claude_tag/bundles/{bundle_id}/credentials/{credential_id}
```

The first path parameter, `bundle_id`, is the Bundle's identifier and begins with `capp_`. The second, `credential_id`, identifies the credential you want deleted and begins with `apc_`. Both are strings. So the `capp_` value follows `/bundles/` in the URL, and the `apc_` value follows `/credentials/`. If you see an `apc_` value right after `/bundles/`, the two have been swapped. Check this before sending, because deleting a credential is irreversible.